**Q: I'm new here. We build on the Claude Console and I'm an admin there. Can I use the Plugins API to see plugin marketplaces?**

Not with that organization. The Plugins API, which includes the beta List Plugin Marketplaces endpoint (`GET /v1/organizations/plugin_marketplaces`), is available only to Claude Enterprise organizations. Claude Platform organizations, the ones managed in the Claude Console, don't have it.

There is a second exclusion: the Plugins API is also unavailable to organizations with HIPAA readiness enabled. Two things therefore need to be true before you write any code against it. The organization has to be a Claude Enterprise organization, and HIPAA readiness must not be enabled for it.